**Two failure branches for a board-game rulebook**

A board-game publisher generates rulebooks and assumes that, with the Claude SDK continuing paused turns automatically, every call returns finished text. Testing shows otherwise.

Automatic resuming of Resumable Messages turns (beta, header `resumption-2026-10-08`) can end short in two ways, and each needs its own branch.

First, the turn may reach the limit the developer set, or have no token. The SDK then hands the turn over as it is. An incomplete block appears in `incomplete_content`, and `content` can be empty, so the code shouldn't assume there is a first block.

Second, one of the resuming requests may fail. The call returns that request's error and no token, which leaves nothing to resume from. The rulebook turn must be started again.